A script in a CRM assistant stamps a "load later" flag on every entry in the tool list just before sending it to Claude. Every request now fails with HTTP 400 and an `invalid_request_error`:

```
At least one tool must have defer_loading=false. All tools cannot be deferred.
```

The flag is `defer_loading: true`, used with the Claude API's tool search tool to keep a definition out of context until Claude discovers it by searching. The script applied it to all tools, including the search tool itself, which must never be deferred. Removing the flag from that entry fixes the error:

```json
{
  "type": "tool_search_tool_regex_20251119",
  "name": "tool_search_tool_regex"
}
```

While changing the script, the developer can also leave the 3–5 most frequently used CRM tools non-deferred, so that Claude can call them without searching first.